**Reaching the `inferenceMaxTokensPerWindow` budget**

`inferenceMaxTokensPerWindow` defines the token budget per window in Claude Desktop on 3P. In version 20.12914.0 or later, when a user reaches it, Claude completes the current answer along with the steps in it and stops before sending its next request to the model. Usage can therefore end up above the budget. The stop is immediate in these cases: the user's other chats and sessions, sessions over SSH or in WSL, while another message from the user is waiting, and while Claude has work running in the background.